The migration ticket for an event-ticketing back-office agent has a single line: switch the model to Claude Fable 5.2. In staging, simple seat-map updates start several helper agents, and each session costs more than expected.

The ticket needs a second item, which is a review of the prompts and harness built for the earlier model. In Anthropic's testing, some instructions and interventions designed for earlier models raised cost, caused side effects, or no longer had any effect on Claude Fable 5.2.

Standing instructions to delegate are the item that matches this symptom. Lines telling the model to hand work to subagents can sit in system prompts, skills, and agent files, so all three need reading before the migration. If Claude Fable 5.2 delegates too much in testing, as it does here, the developer removes the lines that are no longer needed.